**Q: Is `ExtendedKeyUsage` mandatory on the server certificate I'm issuing for an MCP tunnel in Claude Enterprise? Our template leaves it out.**

Leaving it out is allowed. The rule is conditional: when `ExtendedKeyUsage` appears on the certificate, it must include `serverAuth`. `AuthorityKeyIdentifier` is different, since it's always required on a server certificate that you issue for a Claude Enterprise MCP tunnel. It has to be present, and its value has to match the `SubjectKeyIdentifier` of the certificate authority (CA) that signed the certificate. Confirm that your template adds that extension.